**What fills Claude's context window**

Claude's context window is the limited space that holds the material Claude works from during a request. Its contents are measured in tokens, the units in which text is counted. Two kinds of growth matter to a developer who builds an application on Claude.

The first comes from supplied material. Any document or search result that an application sends to Claude is placed in the context window, and a long PDF occupies many tokens there. The second comes from the conversation itself, because every additional turn adds tokens. An app that attaches more and more files moves toward the context window limit, and an agent whose conversations keep lengthening moves toward the same limit.

Some of this material is identical from one request to the next. A system prompt, the standing instructions that an application gives Claude, may be repeated in every request, and so may a reference document. Caching the repeated system prompt or documents saves both time and money.

Supplied documents also give users a way to verify what they read. Citations are references from an answer back to the supplied material. When citations are turned on, the people using the application can check Claude's answers against the documents that the application sent.

Consider an app that answers questions about a long product manual in PDF form. The manual takes up many tokens as soon as it is sent, and each follow-up question and answer adds more. Because every request repeats the manual, caching it reduces time and cost. With citations on, a user who doubts an answer can compare it with the manual.